**Redirect handling in Claude Desktop 20.10192.0 or later**

Claude Desktop 20.10192.0 or later, on 3P, follows one kind of redirect from a managed MCP server, meaning a connector that the organization deploys to users' devices. The redirect must be HTTP 307 or 308, and the only thing it changes must be a slash at the end of the address. From an `http` server, the app follows no other redirect. Versions before 20.10192.0 follow no redirect from a managed server, so for them `url` must be the exact final address.